**Worked example: following one thinking block through a weather lookup**

A user of a Claude API application asks about the weather in Paris. Thinking is on, which means Claude can reason about the problem before answering. In the first request, Claude returns a `thinking` block and a call to `get_weather`. The application runs the tool and builds the messages for the second request of the same assistant turn:

```json
{
  "messages": [
    { "role": "user", "content": "What's the weather in Paris?" },
    {
      "role": "assistant",
      "content": [
        {
          "type": "thinking",
          "thinking": "",
          "signature": "EqMBCkYICxIM..."
        },
        {
          "type": "tool_use",
          "id": "toolu_01CswdEQBMshySk6Y9DFKrfq",
          "name": "get_weather",
          "input": { "location": "Paris" }
        }
      ]
    },
    {
      "role": "user",
      "content": [
        {
          "type": "tool_result",
          "tool_use_id": "toolu_01CswdEQBMshySk6Y9DFKrfq",
          "content": "20°C, sunny"
        }
      ]
    }
  ]
}
```

How much reasoning is shown is the developer's choice, and here the `thinking` text is an empty string. The block still goes back unchanged with its `signature`, because Claude is continuing the same response and needs the reasoning that led to the call.

Three things are true of that block in the second request. It stays in the context, as thinking from earlier in the current turn does on all models. It is charged as input. With prompt caching, it is cached together with the `tool_result` that follows it, here the "20°C, sunny" result.

Had Claude called a second tool before replying, the turn would continue into a third request. The thinking from both earlier requests would then be in that request's context and billed as its input. The turn closes when Claude writes its full answer, such as "It's 20°C and sunny in Paris."